**Q: Could someone show a complete Python request that uses a custom Skill? I've only seen fragments.**

This call to the Claude API uses the Anthropic Python SDK and `claude-opus-5` to generate a status report. It assumes `client` is `anthropic.Anthropic()`, `skill` was returned by an earlier `client.skills.create` upload, and `activity_log` is a string.

```python
response = client.messages.create(
    model="claude-opus-5",
    max_tokens=4096,
    container={
        "skills": [
            {"type": "custom", "skill_id": skill.id, "version": "latest"}
        ]
    },
    tools=[
        {"type": "code_execution_20250825", "name": "code_execution"}
    ],
    messages=[
        {
            "role": "user",
            "content": f"Generate the daily status report from this activity log:\n\n{activity_log}",
        }
    ],
)
```

The Skill attaches in `container.skills`. The `tools` entry enables code execution, which is required because Skills on the API run in that tool's container. No beta header is needed, since Skills are generally available.